Can a fellow organization admin be kept out of one particular Claude Platform workspace? Not while that person remains an admin. Members who hold the organization admin or billing role cannot be removed from workspaces, and their workspace roles are fixed, so the organization role has to change first. A single exception exists: a billing member can be upgraded to the Workspace Admin role.